**Q: Finance wants numbers. What does switching effort cost on a long cached Claude conversation, done each way?**

Anthropic priced both routes in October 2026 on the Messages API, with a cached 101,000-token conversation, the 5-minute cache, adaptive thinking, and no tools. The figures are the prompt side of one request, taken from its `usage` fields at list prices:

| Model | Top-level effort change | Per-message effort change |
| --- | --- | --- |
| Claude Fable 5.1 | $1.02 | $0.025 |
| Claude Opus 5.5 | $0.41 | $0.020 |
| Claude Sonnet 5.5 | $0.20 | $0.010 |

The gap comes from cache writes. The top-level change rewrote 81,000 tokens and read only the 20,000-token system prompt, while the per-message change read all 101,000 tokens and wrote none.